A TRES Finance contact tagged `["Exchange", "Custodian"]` loses both tags if an import file gives it `["Vendor"]`. Anyone who wants to keep old tags while adding new ones must combine the lists beforehand, since the `tres-import-contacts` skill (TRES Finance plugin for Claude Code) will not merge them. Claude is instructed to raise this with the user whenever an update touches a contact that is already tagged. The cause is the mutation `setCustomAccountNameLabelTags`, a replace operation whose arguments are `identifier: String!` and `tags: [String]!`:

```graphql
setCustomAccountNameLabelTags(identifier: $identifier, tags: $tags)
```